A release manager is asked to approve letting an agent's `ssh` client connect to a host the sandbox holds a credential for, and she notices she cannot limit it to particular methods or paths. NVIDIA OpenShell's prover, the gateway's check on proposed policy changes, flags this case as `l7_bypass_credentialed`.

According to the OpenShell v0.1.2 policy advisor guide in anthropics/claude-quickstarts, the finding means a proposal lets a binary using a wire protocol the L7 (application-layer) proxy cannot inspect reach a host where a sandbox credential is in scope. The guide lists `/usr/bin/git`, `/usr/lib/git-core/git-remote-http`, `/usr/bin/ssh` and `/usr/bin/nc`. Protocols opaque to L7 are unbounded by L7 scoping, so the reviewer must decide whether to trust the binary with the credential. The finding blocks auto-approval, which is why the decision reached her.